**The policy file works in the terminal but not on the website**

Oluwaseun, a desktop administrator at a university lab, pushed a `managed-settings.json` with a plugin marketplace allowlist to every workstation. Claude Code refuses unapproved catalogs there, but a researcher just added an unlisted git repository on claude.ai with no complaint.

This is expected. When `strictKnownMarketplaces` and `blockedMarketplaces` live in a managed settings file, an OS-level policy, or another managed source, Claude Code enforces both lists where it reads that source, and claude.ai doesn't read it. To have claude.ai refuse such repositories, he sets the lists in the claude.ai admin console instead. Server-managed settings need a Claude for Teams or Enterprise organization and an Owner role. Even then, claude.ai doesn't re-check the repository the researcher already added.